**Q: I cache the result of `CreateJsonFormat<T>` myself because I assumed it rebuilds the schema on every call. Is that still needed?**

Not for the schema, as of version 13.19.0 of the Anthropic C# SDK. That release, from 2026-12-09, changed the structured output helpers `CreateJsonFormat<T>` and `CreateBetaJsonFormat<T>` so that they infer the schema of your type `T` a single time. Later calls hand back the same `Schema`, and each structured output call allocates less memory as a result.

Keep in mind that the shared `Schema` is read-only. If your code used to get a format and then edit its schema, review it when you upgrade.